**Exercises: rewrite these prompts for Claude Opus 4.6**

Each exercise comes from an application on the Claude API that now targets Claude Opus 4.6, where a prefill (a partial assistant message for Claude to continue) isn't supported on the last assistant turn.

**1.** A meeting-notes tool prefilled `Here is the requested summary:\n` to skip Claude's introduction.

*Answer.* Drop the prefill and instruct Claude in the system prompt:

```text
Respond directly without preamble. Do not start with phrases like 'Here is...', 'Based on...', etc.
```

Asking for the summary inside XML tags also works. Strip the occasional stray opener in post-processing.

**2.** A story generator extended a scene by resending it as an unfinished assistant message.

*Answer.* Make the request from the user side and quote how the earlier text ended:

```text
Your previous response was interrupted and ended with `[previous_response]`. Continue from where you left off.
```

The pattern serves partial completions, interrupted responses and extensions of earlier generations alike.

**3.** A developer wants login code modified and types a question asking whether Claude can suggest improvements to it. Claude replies with advice.

*Answer.* Claude's latest models, Claude Opus 4.6 among them, follow instructions precisely and sometimes take "suggest" at face value. State the action:

```text
Make these edits to the authentication flow.
```

**4.** A system prompt says "CRITICAL: You MUST use this tool when..." about a search tool, and Claude now searches on nearly every turn.

*Answer.* The line was written when the tool was underused. Claude Opus 4.5 and Claude Opus 4.6 respond more strongly to system prompts than previous models, so aggressive language might make tools or skills overtrigger. Soften it to "Use this tool when...".